Lin, a backend developer at a travel startup, chats with Claude through her company's Team plan and also sends requests to the Anthropic API from a booking service she maintains. She has a personal Claude Pro account too, and she isn't sure which deletion rules cover which activity.

Anthropic sorts its products into commercial and consumer groups. Claude for Work and the Anthropic API are commercial products, and the deletion guidance for Team and Enterprise plans belongs to the commercial side. It applies to Lin's work chats: she can delete them from her visible history, while Anthropic also retains data in backend systems. For the booking service, Anthropic publishes a further article about deleting data sent via the API. Her personal Pro account is a consumer product, so the Team and Enterprise guidance does not describe it.